**Q: Which trace files is the failure-analysis subagent allowed to open in a Claude eval loop? I assumed the folder held only training cases.**

That assumption is wrong, and it would leak test data. The eval runner writes a trace for every case, held-out test cases included, so never hand over the whole `traces/` directory. When hill-climbing a Claude-powered app, give the analyzer (the subagent that reads transcripts and proposes changes) the exact paths of this form from the previous round:

```
vN/traces/<id>_rep<k>.json
```

Include only those whose `<id>` is in `_state.json.train_ids`. Alternatively, copy those files to a scratch directory. Also tell the analyzer not to read anything else under `traces/`.